**Weekly report generator, three database lookups per report via tools, results read on Monday. Cheapest way to run it on Claude?**

Use the Batch API, which is where Claude work belongs when no one is waiting on the response.

Your tool loop can be flattened if necessary: fetch the three lookup results yourself in advance, include them as input, and submit each report as one batch request.

Two conditions rule this out. The first is a user waiting for the answer, since batch processing adds latency. The second is flattening that changes how the model reasons, which can happen when it no longer works through the lookups step by step. Compare flattened output against your eval before committing.